To stop Claude from finding sign-in codes or passcodes for anyone in a Team or Enterprise organization, an admin changes a single organization-wide setting. Members keep the ability to enter a sign-in code themselves, but Claude no longer finds a passcode to offer them. The effect may not be immediate, because up to an hour can pass before a running desktop app receives it. The admin turns off **One-time sign-in codes** under **Organization settings > Capabilities**.